A support ticket reaches Lena at a note-taking company: a customer signed up on the website with a Claude account, then added the company's connector in Claude and found a blank workspace. Lena discovers that the web team and the connector team each registered their own OAuth app in the Claude Console.

That split explains the symptom. In signing in with Claude, which is in beta, each OAuth app gives a person a different identifier in the ID token's `sub` claim. The value stays the same only within one app. Because Lena's authorization server finds accounts by `sub`, two apps led to two accounts for one customer. A developer should use one OAuth app for both the product and the connector. When the product already has a sign-in app, the connector team opens that app under **OAuth apps** and sets it up for the connector.